**Checklist: Retiring a Memory Store When a Project Ends**

When a project winds down, its Claude Managed Agents memory store (the persistent, workspace-scoped set of text documents that sessions mount; public beta under `agent-memory-2026-07-22`) may no longer be needed. Stores support `retrieve`, `update`, `list`, `delete` and `archive`. Work through these items before choosing `archive`.

1. **Find the right store.** The `list` operation filters by creation time with `created_at_gte` and `created_at_lte`, and it also accepts `include_archived`. Use `retrieve` to inspect a candidate.
2. **Finish edits to the store.** An archived store can't be updated, so run any last `update` now.
3. **Finish edits to its memories.** After archiving, memories (the individual text files) can't be created or updated.
4. **Check for future sessions.** An archived store can't be attached to new sessions.
5. **Check for running sessions.** Existing attachments continue, but the store rejects new memory writes. An agent that is midway through a task can no longer save notes there.
6. **Be certain.** There is no unarchive operation, so the step is permanent.

Some work can wait until afterwards. Through the API, an archived store still permits these actions:

- reading its memories
- deleting its memories
- redacting past memory versions, the immutable snapshots recorded at each mutation
- deleting the whole store

Additions and edits therefore have to happen before the archive call, while reading and removal remain available on both sides of it.